**The customer approved with no error, then our code exchange failed with `user_profile_already_linked`. I thought Claude Platform OAuth only sent that on the redirect?**

It can come from either place. The token endpoint (`https://auth.claude.com/v1/oauth/token`) returns it when the user profile or the customer's organization was linked another way between the approval and the code exchange. That matches what you saw.

On the redirect, the error signals one of two existing conflicts:

- The customer's Claude organization is already linked to your app through a different user profile.
- The user profile is already linked to your app through a different organization.

Handle the value in both your callback code and your exchange code. Claude Platform OAuth is a Beta Service, so details like this can change.